Code that expects a pause request only while background jobs exist has a gap. In a conversation with `claude-opus-5-6` that uses async tools on the Claude Messages API, such a request can show up when zero tool calls are running, in the first response or the last. The application still has to send a result for it, as it does for any tool that it runs. The tool in question is the wait tool, `wait_20261101`, and Claude can call it in any response for as long as it's declared in `tools`.